**The verbatim lookup in the `data-consolidate` report**

The verbatim lookup is a demonstration inside the data quality report of `data-consolidate`, a skill in Anthropic's Claude for Manufacturing plugin. It shows that the `_verbatim` columns, which keep original key spellings, answer a search by the spelling a source system prints. There is one lookup each for a format-drift, a revision-suffix and a case-and-whitespace spelling, because plant staff search by the number their MES prints. When only one system was read, no second spelling exists, so the report says "not applicable: single-source run" for the lookups and for classes 2 to 5 rather than inventing an example.